A researcher is about to approve a command the analyst proposed when his browser tab reloads, and he expects the prompt to be lost. In the assistant-ui quickstart for Claude Managed Agents, from Anthropic's claude-quickstarts repository, the buttons come back exactly where they were.

When the session parks on `bash`, waiting for permission, the app's reducer (the function that turns the event log into chat messages) stamps `approval: { id }` onto that tool-call part and sets the message status to `requires-action`. That is all assistant-ui needs to render its approval gate. The terminal card shows the exact command with Allow and Deny under it, and Deny takes an optional note. The gate survives a reload because the pending request is in the session's event log, not in browser state.